**Q:** We have a custom tool called `ant__lookup`. Can I enable dynamic workflows first and clean up the tool name in a later update?

**A:** No, the name has to be fixed in that update. In Claude Managed Agents (beta), an agent with a custom tool whose name starts with `ant__` accepts only an update that sends `tools` with no `ant__` name. An `agents.update()` that carries only the `multiagent` change leaves `tools` out, so it isn't accepted. Rename or remove the tool in the update that turns workflows on: send `tools` with `ant__lookup` renamed to something like `lookup`, or dropped, next to the `multiagent` block. Until the name is gone, new sessions for that agent are refused with a 400, while existing sessions go on.